Henrik manages forty developers and wants only three volunteers to try having Claude push fixes to their pull requests. His code lives on a GitHub Enterprise Server instance, and one volunteer also contributes to the company's github.com repositories.

PR Steward's **Runs for** setting controls whose pull requests it works on. It sits under the **Steward** switch on the Claude Ship page in Organization settings. **All eligible authors** is the broad choice. **Listed users only** suits a pilot with a few people, and it takes their GitHub usernames.

Henrik selects **Listed users only**. For GitHub Enterprise Server repositories, he enters the username that each volunteer has on that instance. For the volunteer who also opens pull requests in the organization's github.com repositories, he enters both usernames.